Ingrid, a platform engineer, already has a small program that prints a token for Google Cloud federation. She points the self-hosted Agent Proxy for Claude Code at a credential file that runs this program, and her test request fails.

The proxy refuses executable sources, along with AWS and certificate sources. The credential file, whose path goes in `GOOGLE_APPLICATION_CREDENTIALS`, can be one of three kinds:

- A service account key
- Workload Identity Federation
- Service account impersonation whose source is one of the other two

For federation, the token must come from a file, or from a URL on a loopback or link-local IP address. Ingrid can keep federation by having the token written to a file, or served at such a URL, and naming that source in the credential file. She then tests again, since the proxy starts even with a bad file.